**`InstallationSettings.Update` and `InstallationSettings.Remove` in the Anthropic Go SDK (beta)**

`client.Beta.Organization.Plugins.InstallationSettings.Update` sends POST /v1/organizations/plugins/{plugin_id}/installation_settings/{target} and returns `*anthropic.BetaPluginInstallationSetting`. `InstallationSettings.Remove` sends DELETE to the same path and returns `*anthropic.BetaDeletedPluginInstallationSetting`. Both beta methods of the Anthropic Go SDK act on an organization plugin's installation setting for one target, the value that fills `{target}` in the path. That target, and not the plugin ID, is the string passed after the context.

```go
// updateParams: anthropic.BetaOrganizationPluginInstallationSettingUpdateParams
setting, err := client.Beta.Organization.Plugins.InstallationSettings.Update(ctx, target, updateParams)

// removeParams: anthropic.BetaOrganizationPluginInstallationSettingRemoveParams
removed, err := client.Beta.Organization.Plugins.InstallationSettings.Remove(ctx, target, removeParams)
```